`read:compliance_user_data` is the scope that a Compliance Access Key needs in order to resolve the name or title behind a Claude Compliance API activity. The activity supplies an ID of the form `claude_file_*`, `claude_proj_doc_*` or `claude_artifact_version_*`, and that ID goes to the matching metadata endpoint for files and artifacts. Two situations rule the lookup out: the file, document or artifact has been deleted, or the activity contains none of these IDs.